**Cases a chargeback script has to handle besides real cost codes**

A script that assigns Claude Enterprise cost to cost codes meets two things that aren't codes. One is a single row for usage with no value; even members who tag everything generate some cost without a tag value. The other is any value beginning with `anthropic:unknown`, which falls outside the tag's values. The remaining rows, one per value with usage or cost, come from grouping a Usage and Cost Analytics API report by `tags.claude_apps[cost_code]`, in beta for eligible organizations.